`number_management_numbers:write:master` is a classic Zoom OAuth scope listed in the classic scopes reference of the Zoom plugin for Claude, which lives at `partner-built/zoom-plugin` in the GitHub repository anthropics/knowledge-work-plugins. Its description reads: Manage sub account's phone number detail in "Number Management". It appears under the NumberManagement heading. Many scopes in that reference come with a list of associated APIs, but this entry has a description only and lists no associated APIs.